Only the finance team is getting new computers this month, and their administrator, Kwame, wants those people to move their own chats without opening that ability to the whole company. He manages Claude Desktop on third-party (3P) through the Enterprise Admin Console.

Export and import are off by default, and he first reviews what can leave and enter a device. The controls are on the console's **Capabilities** page, under **Claude.ai data import**. There are two switches: **Enable import** and **Enable export for import on another device**. A device move needs both. To turn them on for some users only, such as the finance team, Kwame uses a per-group permission policy.

After that, he sends the team the export steps. Each person exports a zip file on the old computer and imports it on the new one.